**In-memory storage: the default for self-hosted Claude Managed Agents**

In-memory storage is what a self-hosted Claude Managed Agents server uses when you have set up no database, and having no database is the default. Agents, sessions, session history, and similar data then live only in the server's memory, and a restart erases them. Once you set up a database of your own, the server stores that data there.